**Q: `initializing_sessions` on my Claude Code self-hosted runner stays above zero. Are those sessions all stuck starting up?**

Not necessarily. `claude_code_self_hosted_runner_initializing_sessions` counts sessions in the init phase, which lasts from assignment until the session's child process emits its init event. Some of those sessions may have loaded fine and simply have nothing to run, such as a paused session that a user opens without sending a message.

`claude_code_self_hosted_runner_ready_idle_sessions` counts exactly that subset. It is part of the `initializing_sessions` count, so compare the two before assuming startup is stuck. It requires v2.1.337 or later on both the runner and the child. Self-hosted environments are in public beta on Team and Enterprise plans.